An equity research associate named Lena keeps her team's own model layout in a file and wants Claude to fill that layout. She is unsure how to point Claude at it, and what happens if she forgets.

The `3-statement-model` command in the financial-analysis plugin of Anthropic's financial-services repository accepts the location of a template file as its argument. The command file's header shows the hint:

```
---
description: Fill out a 3-statement financial model template
argument-hint: "[path to template file]"
---
```

When Lena supplies a file path, the command tells Claude to use that file as the template for the Income Statement, Balance Sheet and Cash Flow Statement. When she runs it with no path, the command tells Claude to ask her for her model template. In both cases the template comes from her, either with the command or in reply to Claude's question.